A graduate student keeps years of simulation results under her home directory and lets Claude Code tidy build folders in her terminal. Her fear is one badly aimed delete that wipes the whole account, so she copies everything to a USB drive before each session.

Claude Code has a built-in check aimed at this risk. It protects a set of directories called critical paths from `rm` and `rmdir` commands, including the filesystem root, the home directory and the working directory. Claude Code inspects these commands before they run, and no allow rule approves one whose target it recognizes as a critical path.

The check can miss some commands, so she shouldn't treat it as her only protection. It doesn't replace an operating-system control such as sandboxing, where the operating system itself limits which paths Bash commands can write to.